**My continue requests are stripped down to the new messages plus `previous_message_id`. Does the thread know which container I was using, and may I add a skill later?**

No to both. A Messages API message thread (beta) stores the conversation, but it does not store the container `id`. Unlike `system` and `tools`, which belong only on the create request, `container` must be sent on every request of the thread that uses it.

The `skills` inside `container` are a fixed field, so each request needs the same ones. Adding, removing or changing a skill returns a 400 `thread_fingerprint_mismatch`. For different skills, begin a new thread by sending the full conversation in a create request.